**I added `Bash(curl *)` to our Claude Code deny list. That blocks curl completely, doesn't it?**

It doesn't. That deny rule matches `curl` as Claude writes it in the command, so it depends on the command text. A command in the form `sh -c 'curl …'` is missed by the rule.

```json
{
  "permissions": {
    "deny": ["Bash(curl *)"]
  }
}
```

If you want network enforcement in Claude Code that holds regardless of how the command is worded, add a sandbox block with `allowManagedDomainsOnly` to your organization's server-managed settings, the JSON configuration that Owners on Claude for Teams and Claude for Enterprise plans define in the claude.ai console.